**Should a cited block match the document word for word?**

A test that compares the words of a cited answer block with the quoted passage and demands equality can fail on a valid Claude API response. The block might say "important findings" when the document's sentence is "These are important findings." Another might say "water is essential" while the PDF reads "Water is essential for life." The answer's wording lives in the block's `text` field. The document's own words are in each citation attached to that block, under `cited_text`.